**Q: Somebody mentioned that NBIM employees took to Claude so much they started using it outside work, even with their kids. That sounds like a stretch, but is it right?**

It's right, according to Anthropic's financial services guide to building autonomous AI agents. The guide says the cultural transformation at Norwegian Bank Investment Management (NBIM), manager of Norway's sovereign wealth fund, has been so complete that employees now bring Claude home. There they use it for personal tasks, and the guide specifically mentions employees helping their children with schoolwork. This followed NBIM's deployment of Claude for Enterprise to all 700 of its employees across laptops, phones and tablets.